On one laptop out of four, the `ant` CLI behaves as if the team's Google Cloud configuration weren't there. The team writes a maintenance-log summarizer for elevator technicians using Claude Models on Google Cloud (Anthropic managed), and that laptop was used for other Claude projects before.

Leftover settings are the first thing to check. Four kinds can take precedence over the Google Cloud settings: an API key, an authentication token, a configuration profile, and Anthropic's federation variables. They should be left unset.

`ant auth status` settles the question, because the CLI is using Google Cloud when the `Google Cloud` row carries the `(active)` mark. This team passes its IDs as flags, so the status command needs the same flags:

```bash
ant auth status \
  --google-cloud-project YOUR_PROJECT_ID \
  --google-cloud-workspace-id YOUR_WORKSPACE_ID
```